**Change-window card: watching new pods after a Helm change to an MCP tunnel**

Keep this card open while a change rolls out to a Claude Enterprise MCP tunnel on Helm. It uses the install name `mcp-tunnel`, and for a research preview tunnel it holds only on release 3.0.0 or later.

Don't close the window on an unfinished rollout. Traffic may still flow, but the old pods keep serving only until they restart, so correct the stall immediately. Look at a new pod and act on what you see.

*Waiting on the cluster or a Secret*

- `Pending`: a rollout adds a pod, so check that the cluster has room for it.
- `CreateContainerConfigError`: find `tunnel.connectTokenSecret` and verify that the Secret it names has a `connect-token` key.
- `Init:0/1`: if the Secret for the server certificate is absent, or lacks one of its keys, create `tunnel-tls` again or run setup again.

*Failing with an error to read*

```bash
# Init:Error or Init:CrashLoopBackOff
kubectl -n mcp-tunnel logs <pod> -c check

# CrashLoopBackOff
kubectl -n mcp-tunnel logs <pod> -c tunnel-client --previous
kubectl -n mcp-tunnel logs <pod> -c mcp-proxy --previous
```

Fix the value that the error names, then apply the change. One case differs: a certificate error in the `check` log means working through the causes of `tls handshake failed`.

*Started but unready*

A pod that is `Running` and not Ready gets two checks. Use the tunnel client's `doctor` command to learn why it never connects, and also determine whether the tunnel is at capacity.